Eleven seconds of frozen video is what Seedance 2.0 R2V (reference-to-video) can return for a closer segment whose reference image shows the subject already settled in the final pose: lying down, fully relaxed, hands at sides. The fix is a reference that catches the subject mid-gesture, paired with action lines built on motion verbs. The QuickDesign skill's UGC video pipeline names the problem case a "still life" reference and advises against it.